A mid-conversation system message is a system message that a developer appends partway through a Claude API conversation. It works on the models that accept it, so model support is the first thing to verify. Turn-scoped system messages are a related option and have their own beta header. The page `https://platform.claude.com/docs/en/build-with-claude/mid-conversation-system-messages.md` shows how to append the message, lists the accepting models and describes the effect on the prompt cache.